The Google Calendar connector is set up once, from your connector settings in Claude, and Claude can then use it in any conversation where you turn it on. To turn it on, select **+** at the lower left of the message box, find **Google Calendar** under **Connectors** or **Plugins**, and switch it on. You can then ask about your schedule or ask Claude to add or change an event.